The Deals tab of the lightweight CRM, which Anthropic's crm-autopilot skill (Small Business plugin) has Claude build for owners with no CRM, contains ten columns: Deal, Company, Contact, Value, Stage, Next step, Next step date, Last activity, Source and Notes. Deal is a short name the owner recognizes. Last activity is auto-updated, and Source records how they found the business. The skill describes Next step as "the single most important column."